**How to Create a Custom Notification Letter Template for the Prior Authorization Review Skill**

These steps apply to the Prior Authorization Review skill, a Claude Code skill for health insurance payers in the anthropics/healthcare repository. A placeholder is a bracketed name that the skill replaces automatically when it generates a letter.

1. **Start a new file.** Plain text (`.txt`), Markdown (`.md`) and any other text-based format are supported.
2. **Customize the letterhead, formatting and content.** The skill's template guide advises replacing the placeholder letterhead with your organization's own.
3. **Insert the placeholders.** Eleven are common to all letters: `[DATE]`, `[PROVIDER_NAME]`, `[PROVIDER_NPI]`, `[MEMBER_NAME]`, `[MEMBER_ID]`, `[DOB]`, `[SERVICE_DESCRIPTION]`, `[CPT_CODES]`, `[ICD10_CODES]`, `[POLICY_ID]` and `[POLICY_TITLE]`. Keep the spelling and the brackets exact, as in `[MEMBER_NAME]`.
4. **Check the required elements.** The guide advises making sure that regulatory disclosures are present, such as appeal rights in denial letters.
5. **Save the file under a descriptive name.** The name needs a decision type keyword. The skill recognizes `medicare_approval_letter.txt`, `commercial_denial_template.txt`, `medicaid_pend_notification.txt`, `approval.txt` and `deny_letter.txt`. It will not recognize `notification.txt` or `template.txt`, since neither contains such a keyword.
6. **Repeat for each payer type.** The guide recommends separate templates for Medicare, Commercial and Medicaid.
7. **Test the result.** Run a test prior authorization request to verify the formatting.